Claude Models on Google Cloud (Anthropic managed) lists two APIs for the Files API, the feature that keeps an uploaded file and identifies it by `file_id`. The Messages API is Available on all models, and Managed Agents is Available on all models too. A developer on this platform can therefore cite a stored file in a Messages request or mount it in the sandbox of an agent session.